A ticketing company has three codebases that will all use Claude through Google Cloud: a Python job that tags support messages, a TypeScript web backend, and a C# box-office service. The developer setting up the builds needs the right dependency for each.

All three target Claude Models on Google Cloud (Google managed), and the Anthropic SDK is packaged differently per language. Python gets `AnthropicVertex` by installing the `anthropic` package with its `vertex` extra:

```bash
pip install -U "anthropic[vertex]"
```

TypeScript gets its `AnthropicVertex` client from a dedicated npm package:

```bash
npm install @anthropic-ai/vertex-sdk
```

The C# service, which uses `AnthropicVertexClient`, adds its package with the dotnet tool:

```bash
dotnet add package Anthropic.Vertex
```

After installation, each client authenticates with Google Cloud's Application Default Credentials.